Eligible voters on a Model Context Protocol (MCP) Specification Enhancement Proposal (SEP) are all current Core Maintainers, including Lead Maintainers. Emeritus members are not eligible. Acceptance needs more than half of the Core Maintainers in favor, and abstentions and absences do not count as votes in favor. A majority of the maintainers attending a meeting is not sufficient on its own.